Pasting a key into a prompt looks like a quick way to let an agent call an outside service, but in Claude Managed Agents the key then persists. It becomes part of the event history, stays readable via the API for as long as the session lives, and is included in compaction summaries. A call to `events.list()` returns that history. For this reason, API keys are kept out of both the system prompt and user messages.